Yesterday an administrator at a hotel group set up an empty "front-desk" plugin collection in claude.ai. The developer who must fill it usually learns a collection's ID by reading plugins that already live there, and this time there are none.

The marketplace list in the Claude Enterprise Plugins API solves this, because it shows a marketplace (a collection of plugins) before that marketplace holds any plugin. Calling `GET /v1/organizations/plugin_marketplaces` with an Enterprise Admin API key that has `read:plugins` returns each marketplace with its `name` and its `id`, which begins with `marketplace_`. That ID serves two purposes: uploading into the marketplace and filtering the plugin list by it.

One entry behaves differently. The library marketplace is absent from the list until something has first been created in it, whether in claude.ai or through the API.